**Minimum rights for a role that puts our own key on new workspaces**

*Our provisioning role on Claude Platform on AWS sets up workspaces with an already registered KMS key. I was going to give it `UpdateKey`. Is that the correct action?*

No. Attaching a registered customer-managed encryption key counts as an operation on the workspace, so the authorizing IAM action is `CreateWorkspace` or `UpdateWorkspace` in the `aws-external-anthropic` namespace. `UpdateKey` belongs to the actions that manage key registrations.

The workspace action alone isn't enough. Whichever principal does the attaching must also hold three AWS KMS permissions on that key:

```text
kms:DescribeKey
kms:Encrypt
kms:Decrypt
```